**Q: I pasted our server into Claude as a custom connector to demo the sign-up dialog. Nothing showed. Bug?**

That's expected. Claude doesn't display the beta **Continue with Claude** dialog box to someone who added your server as a custom connector. Add the connector from your listing instead, once Anthropic has turned the dialog box on, or use the connector's test page on claude.ai.

Two other states hide it as well. One is already having the connector with sign-in to your product completed; removing the connector and adding it again brings the dialog box back. The other is a connector button that reads **Reconnect** or **Re-authorize**, for example after a failed connection.